Pluto, the example company in Claude Academy's course on deploying Claude Enterprise, gives the Access decision (surfaces and connectors) to its IT lead, the same person who owns the directory and sign-in. One kind of grant needs a second approval: the risk lead for Payments & Trust signs off on any connector grant that writes. The co-signature exists because a write-capable connector adds data risk.